**We're on Claude Enterprise and manage identity centrally. Can I enable Claude Cowork for just two departments, using groups from our identity provider?**

Yes. Role-based access controls, which Anthropic announced on April 9, 2026 for Claude Enterprise, cover this case. As an admin, you organize users into groups, either manually or via SCIM from your identity provider. You then assign each group a custom role, and the role defines which Claude capabilities the group's members can use. That lets you turn Claude Cowork on for specific teams, such as your two departments, and adjust as adoption grows. The controls are configured from the admin console.